**Can I just install Anthropic's knowledge work plugins and use them as they are, or do they need setup for my company?**

You can use them straight away, but Anthropic's README for the anthropics/knowledge-work-plugins repository calls them "generic starting points." A plugin there is a bundle of skills, connectors, slash commands and sub-agents for one job function, such as sales, legal or finance, built for Claude Cowork and also compatible with Claude Code. Out of the box, each one gives Claude a strong starting point for helping anyone in that role. The README says they become much more useful once you customize them for how your company actually works, meaning your tools, your terminology and your processes.